Ethics, transparency and trust, combined with cutting-edge technology, were what Asana required when it chose a large language model provider for its work management platform. The provider it partnered with was Anthropic, maker of Claude. In Anthropic's customer story, the view that the two companies "have pursued the same goals since the beginning" comes from Asana's Head of Product for AI, Paige Costello.